An agency bills clients for an agent that fills in event-registration forms on the web. Its developer keeps a spreadsheet that hard-codes 6,600 tokens as the setup cost of each request, and the totals never quite match what the requests consumed.

The spreadsheet uses an approximation. Declaring the browser use tool (`browser_toolset_20260801`) with its default member tools adds about 6,600 input tokens, but the amount differs slightly on Claude Sonnet 5 and changes when members are enabled or disabled. Claude Platform offers two better sources. After a Messages API call, the `usage` field of the response gives the exact count for that request, which suits client billing. Before a call, the token counting endpoint provides an estimate, which suits quoting a job. The developer can replace the constant by recording `usage` from each response and using token counting for forecasts.